A litigator who tracks a dozen cases separately starts a chart and is asked which case it belongs to. Her friend, an in-house counsel using the same tool, has never seen that question. They compare notes.

The difference comes from the `## Matter workspaces` setting in the practice-level CLAUDE.md, which the `/claim-chart` skill of Anthropic's litigation-legal plugin (repository anthropics/claude-for-legal) checks. For in-house users, `Enabled` is `✗` by default, so the skill uses practice-level context and the matter machinery stays invisible.

When workspaces are enabled and no matter is active, the skill tells Claude to ask which matter the chart is for. The litigator can either say `practice-level` or run:

```
/litigation-legal:matter-workspace switch <slug>
```

Claude is also told never to read another matter's files unless `Cross-matter context` is `on`.